**Q: Claude in Slack either changes things I wanted to see first or keeps stopping to ask me about trivia. How do I get the balance right?**

State the split in the task. Claude Tag needs to hear which decisions it can make on its own and which it must bring to you before acting:

```text
@Claude update the retry logic the way this thread decided. Handle test failures and lint yourself. Come back to me before changing any public interface, and for anything you're not sure is in scope.
```

If you don't say, Claude judges each case itself. It may make a change you wanted to see first, or ask so often that it spends most of the task waiting for replies. These instructions steer Claude without restricting it, so back essential checkpoints with an enforced control.